Two-person approval is required for sensitive operations on Anthropic's side. On the agency side, organization administrators can look back at administrative actions, since these are written to an audit log that they are able to review. Anthropic lists both measures under the heading "Oversight by design" when describing Claude for Government.